**Q: ANPR into policy-diff. Full gap table?**

A: No. When the input to the `policy-diff` skill (regulatory-legal plugin, Anthropic's claude-for-legal repository) is an ANPR (advance notice of proposed rulemaking) or an RFI (request for information), the skill treats it as a pre-rule document that imposes no requirements. It tells Claude not to run a full gap-closure diff and not to produce per-requirement "no gap" rows, since there is nothing to diff your policies against. What Claude produces is a pre-positioning analysis: a single paragraph that names the company's future exposure and the policies that exposure would touch.